The Usage and Cost Analytics API (beta) on Claude Platform consists of two endpoints, and both use the GET method. `GET /v1/organizations/analytics/usage` reports token counts and request counts for the organization. `GET /v1/organizations/analytics/cost` reports the organization's cost in USD. The paths differ only in the last segment, `usage` or `cost`.